Step 2 of the aia-generation skill, in Anthropic's claude-for-legal AI governance plugin (ai-governance-legal), is intake. It happens before anything is written and is conducted as a conversation, not a form to send out. On the system itself, Claude asks what the AI does in plain language rather than marketing copy, which model or vendor powers it, and whether it is fine-tuned or off-the-shelf. It also asks whether the output is generated text, a score, a classification, a recommendation or an action.